A pub quiz company generates thousand-question banks with Claude. Its script needs two answers after every response: is there more to fetch, and what value continues the work? The first attempt counted the questions and guessed.

With Resumable Messages, the Claude API beta turned on by the `resumption-2026-10-08` header, both answers sit inside `stop_details`. A response that paused and can be continued carries this:

```json
"stop_details": {
  "type": "max_tokens",
  "resumption": { "type": "available", "token": "Er0BCkYIBxgC..." }
}
```

The string at `stop_details.resumption.token` is the resumption token, which the script copies into `resumption.token` on the next request. The loop condition is `stop_details.resumption.type`: as long as it reads `"available"`, the script resumes again, and it stops when no `available` token comes back. Each of those requests is billed, so the loop also needs a limit of its own.